Skipping the Anthropic SDK does not rule out linking Claude API spans to an application's OpenTelemetry trace. The caller, whether raw HTTP code or some other client, puts the trace context of the active span into the request's headers itself. That context travels in the `traceparent` header, and Python code adds it with `TraceContextTextMapPropagator().inject(headers)`.

```python
import os

from opentelemetry.trace.propagation.tracecontext import TraceContextTextMapPropagator

headers = {
    "x-api-key": os.environ["ANTHROPIC_API_KEY"],
    "anthropic-version": "2026-10-21",
    "content-type": "application/json",
}
TraceContextTextMapPropagator().inject(headers)  # traceparent for the active span
```